**Amazon Bedrock and Google managed Claude: who gets the prefix check error**

Amazon Bedrock applies the prefix check 400 error on Claude Fable 5.1, Claude Opus 5.5, Claude Sonnet 5.5, and Claude Haiku 5.5 to AWS accounts whose first use of any Claude model on Bedrock was on or after August 31, 2026. Claude Models on Google Cloud (Google managed) applies it to projects that first used Claude there on or after that date. Older accounts and projects can get a 400 error or no error. The prefix check fails when content before a resent thinking block changed; these results apply with `prefix_mismatch_behavior` unset.